**Turning Python exceptions into tool results for Claude**

A single Claude API response can request several tools, each in its own `tool_use` block, and any of them may raise an exception. Every request should still produce a result: JSON-serialized output when the tool works, or the exception's text plus an error flag when it fails. A hand-written Python loop achieves this by placing `try`/`except Exception as exc` inside the iteration, around one call at a time. In the loop body below, `block` is the current `tool_use` block, `run_tool` is the application's dispatcher and `tool_results` is a list.

```python
try:
    result = run_tool(block.name, block.input)
    tool_results.append(
        {"type": "tool_result", "tool_use_id": block.id, "content": json.dumps(result)}
    )
except Exception as exc:
    tool_results.append(
        {"type": "tool_result", "tool_use_id": block.id, "content": str(exc), "is_error": True}
    )
```